**Making a failed server-side unlink fail loudly**

A Python service that ends a customer's Linked billing connection, in the Claude Platform OAuth beta, should raise an error on an unsuccessful response. It posts the stored connection ID along with the app's client ID and client assertion (a JWT), using `httpx2`, which the Anthropic SDK includes:

```python
import os
from pathlib import Path

import httpx2

assertion = Path(os.environ["CLIENT_ASSERTION_FILE"]).read_text().strip()
body = {
    "connection_id": "ocon_01HV9Z",
    "client_id": "clid_01ABcDeFgHiJkLmNoPqRsTuV",
    "client_assertion_type": "urn:ietf:params:oauth:client-assertion-type:jwt-bearer",
    "client_assertion": assertion,
}

response = httpx2.post("https://auth.claude.com/v1/oauth/revoke", json=body, timeout=10)
if not response.is_success:
    raise RuntimeError(f"Revoke failed: {response.status_code} {response.text}")

print(response.json()["revoked_connection_ids"])
```

This POST is the revocation request.